"Which package, and which argument goes first?" A contractor finishing a Go chatbot for a climbing gym knows that the Anthropic Go SDK can pin saved JSON to a Claude API request struct, but his build won't accept his guesses.

The function is `param.SetJSON`. It lives in the SDK's `param` package and requires SDK v1.20.0 or later. The raw JSON bytes come first, and a pointer to the parameter struct comes second:

```go
import "github.com/anthropics/anthropic-sdk-go/v2/packages/param"

var params anthropic.MessageNewParams
if err := params.UnmarshalJSON(b); err != nil {
	panic(err)
}
param.SetJSON(b, &params)
```

Here `b` holds the saved request. `UnmarshalJSON` makes the fields readable, and `param.SetJSON` attaches `b`, which the SDK sends in place of the body fields of `MessageNewParams`, even if one is later changed. For a value that is itself a union, such as one `MessageParam`, he leaves out the `UnmarshalJSON` step.